**`McpStdioServerConfig` fields**

`McpStdioServerConfig` is the Python Agent SDK `TypedDict` for an MCP server that uses the stdio transport. Its only required field is `command`, a string. You may add `args`, a list of strings, and `env`, a dict that maps strings to strings. The `type` field takes the value `"stdio"` but is optional, for backwards compatibility.

```python
class McpStdioServerConfig(TypedDict):
    type: NotRequired[Literal["stdio"]]  # Optional for backwards compatibility
    command: str
    args: NotRequired[list[str]]
    env: NotRequired[dict[str, str]]
```